**`model_base_url` and `model_auth_token` in the Claude Security GitHub Action**

`model_base_url` and `model_auth_token` are the two inputs that send the Claude Security plugin's GitHub Action through a model gateway. The first holds the gateway's https URL. The second reads a secret, such as `MODEL_GATEWAY_KEY`, whose key can make model requests and nothing more. The gateway must meet Claude Code's gateway requirements, and it must route both the model aliases and the models that the plugin's CI.md lists under "Setup with a cloud provider".

```yaml
      - id: claude-security
        uses: anthropics/claude-plugins-official/plugins/claude-security
        with:
          model_base_url: https://{your-gateway}
          model_auth_token: ${{ secrets.MODEL_GATEWAY_KEY }}
```